**What a `view-pdf` signature is and is not**

The `view-pdf` skill of the PDF Viewer plugin (GitHub repository anthropics/knowledge-work-plugins) titles its signing workflow "Signing (visual, not certified)". It attaches this disclaimer: "This places a visual signature image. It is **not** a certified or cryptographic digital signature." In practice Claude adds the user's signature or initials picture to the page as an annotation with `type: "image"`, the same annotation type used for logos. Certified digital signatures also appear on the skill's out-of-scope list, which limits it to image stamping.